Starting a screen share from a React app in a Zoom Video SDK session involves a component and a function call. The app renders `<LocalScreenShareComponent ref={ScreenshareRef} />` and then invokes something like `startScreenshare({ audio: true })`, for example from a button's click handler. Both the ref and the function are supplied by the `useScreenshare()` hook, which `@zoom/videosdk-react` provides for managing screen sharing.

```tsx
const { ScreenshareRef, startScreenshare } = useScreenshare();

<LocalScreenShareComponent ref={ScreenshareRef} />

<button onClick={() => startScreenshare({ audio: true })}>Start Screen Share</button>
```